**Developer > Configure Third-Party Inference… for Claude Models on Google Cloud (Anthropic managed)**

**Developer > Configure Third-Party Inference…** opens the in-app configuration window of Claude Desktop on 3P. To connect to Claude Models on Google Cloud (Anthropic managed), the Claude API operated by Anthropic and billed through Google Cloud, set up the device's authentication method before opening the window. Then, in the **Connection** section, choose **Claude Models on Google Cloud (Anthropic managed)** as **Inference provider** and complete **Google Cloud project ID** and **Claude workspace ID**. The provider needs Claude Desktop 19.9903.0 or later, or 19.28495.1 or later for in-app Google sign-in.